**Q: Our internal root certificate is trusted on every laptop, yet Claude Code started refusing TLS connections in mid-December 2026. Why would a trusted cert fail?**

Being trusted is no longer enough. Claude Code 2.1.347 (December 14, 2026) made a breaking change to TLS: it refuses trusted root and intermediate certificates in two cases.

- The certificate isn't marked as a certificate authority.
- The certificate is limited to another use.

The fix has two parts: reissue the affected certificates, and remove the old copies. Check the intermediates as well as the root, because the rule covers both. If your failures began when machines updated to 2.1.347, which `claude --version` will confirm, this change is the first thing to examine.